**How to write a legacy command for a Cowork plugin**

These steps follow the create-cowork-plugin skill in Anthropic's knowledge-work-plugins repository, which prefers skills for new plugins but still documents commands.

1. Create a Markdown file at `commands/command-name.md`.
2. Add YAML frontmatter if you want it. None of the four fields is required: `description` (for `/help`, under 60 characters), `allowed-tools`, `model` (`sonnet`, `opus` or `haiku`) and `argument-hint` (for autocomplete).
3. Write the body as directives, because a command instructs Claude and is not a message to the user.
4. Bring in input. `$1`, `$2` and `$3` hold positional arguments, `$ARGUMENTS` holds all of them as a single string, `@path` adds a file's contents to the context, and `` !`git diff --name-only` `` shows the form that runs bash inline.
5. Reference files bundled with the plugin through `${CLAUDE_PLUGIN_ROOT}`, which keeps the paths portable.

The skill's own example reviews a file passed as the first argument, using `@$1` to include it:

```markdown
---
description: Review code for security issues
allowed-tools: Read, Grep, Bash(git:*)
argument-hint: [file-path]
---

Review @$1 for security vulnerabilities including:

- SQL injection
- XSS attacks
- Authentication bypass
- Insecure data handling

Provide specific line numbers, severity ratings, and remediation suggestions.
```

The `allowed-tools` field, a string or an array, follows three patterns: a list of specific tools, Bash limited to particular commands, and specific MCP tools named in an array.

```yaml
# Specific tools
allowed-tools: Read, Write, Edit, Bash(git:*)

# Bash with specific commands only
allowed-tools: Bash(npm:*), Read

# MCP tools (specific)
allowed-tools: ["mcp__plugin_name_server__tool_name"]
```